**From about $15 to about $3: an ingestion cost reported in 2024**

Roughly $15 was the stated cost of having Claude generate context for all 737 chunks of a codebase dataset without cached input, and roughly $3 was the cost with it. Both numbers come from the Claude Cookbook contextual retrieval guide of September 13, 2024, which told readers that the token usage statistics would show 70-80% of input tokens coming from cache. Each chunk's request repeated its full document, and the feature that made those repeated tokens cheaper was prompt caching.